A newly appointed plant manager at a gearbox maker keeps hearing the same two regrets after quality problems: nobody checked whether the defect had happened before, and nobody told the customer quickly enough. Her whole team agrees that both jobs matter, so she wonders why they keep slipping.

Anthropic's Claude for Manufacturing plugin, in the anthropics/claude-plugins-official GitHub repository, addresses this pair in its `ncr-writeup` skill, which writes up nonconformance reports (NCRs). The skill includes a reference on recurrence (the search for earlier occurrences) and escape (a nonconforming part that reached a customer). Its diagnosis is that both steps fall due at the moment everybody is busy, so they get skipped despite general agreement. The skill therefore makes both automatic: the recurrence search runs when the NCR is written, and the customer notification is drafted as soon as containment finds parts at a customer.